Your Anthropic representative is the person to contact if reading enforced settings yields 404 Not Found on every request, whichever linked organization you try. One cause of that status is a parent organization that lacks access to the endpoint. Access is switched on for each parent organization individually and apart from the other Compliance API endpoints. The endpoint with this separate enablement is the Compliance API's effective organization settings endpoint, at `/v1/compliance/organizations/{org_uuid}/settings`.